**"Publish to org" is missing on a skill in Claude. Why?**

There are two likely causes. The first is that your organization's Publishing setting may be turned off. On Team and Enterprise plans, members can publish skills to the organization only when an owner has turned publishing on.

The second is that the skill may not be one you created. A skill a colleague shared with you, one of Anthropic's built-in skills, or one you installed from your organization's library can't be published by you.

Confirm where the skill came from first. If you made it yourself and the button still isn't there, ask your organization owner about it.